`waypoints/protocol_complete.md` is the final document produced by the clinical-trial-protocol skill in Anthropic's anthropics/healthcare repository, created in Step 5 by concatenating three section files. The skill expects the file to be about 500KB-2MB in size and about 5,000-15,000 lines long, and to contain all 12 protocol sections, numbered 1-12. These figures are approximate expectations for the concatenated output.